**"Restore a database backup": where to stop and what follows**

"Restore a database backup" is the standard procedure for self-hosted Claude Managed Agents, and keeping a pause means leaving it before the "Start the old server" step. Next, give the server both encryption keys if the key was rotated since the backup. On Kubernetes, start the servers by running `helm upgrade` on the server chart. Autoscaled deployments need a separate two-step procedure, because the usual upgrade doesn't start stopped servers. Should `helm upgrade` fail while the servers are ready, fix the failure before going on.